**`encrypted_content` in `advisor_redacted_result`**

`encrypted_content` is the required string field of an `advisor_redacted_result`, one of the content forms of an `advisor_tool_result` block in the beta Messages API of the Claude API. The value is an opaque blob that a prior response produced. When it goes back to `POST /v1/messages` in a later request, it must be round-tripped verbatim, meaning returned exactly as it was received.

```json
{
  "type": "advisor_redacted_result",
  "encrypted_content": "<exact string from the prior response>"
}
```